# Domain lists for the web tools in Claude Managed Agents

Claude Managed Agents includes two web tools in the prebuilt toolset `agent_toolset_20260401`: `web_search` and `web_fetch`. Each tool's `configs` entry can carry `allowed_domains` (the only hosts it may reach) or `blocked_domains` (hosts it may never reach), but not both. The two kinds of list follow the same rules.

**Size.** A list holds between 1 and 64 domains. Each domain is 1 to 255 characters long and may appear only once in that list. Zero entries is not a way to say "no restriction": an empty list is rejected. To leave a tool unrestricted, omit the field or send `null`.

**Format.** An entry is a plain hostname such as `example.com`. A scheme (`https://example.com`), a port (`example.com:443`) and a wildcard (`*.example.com`) are all invalid. Letter case does not matter, and one trailing `/` is ignored.

**Scope.** Subdomains are covered without a wildcard. Listing `example.com` covers `example.com` itself and `docs.example.com`. Coverage runs downward only, so `docs.example.com` covers neither its parent `example.com` nor its sibling `api.example.com`. The prefix `www.` gets no special treatment. List the bare domain to cover the site with and without it.

**Names that are refused.** These never pass validation:

- IP addresses, in any form
- bare TLDs and registry suffixes, such as `com` and `co.uk`
- single-label names, such as `intranet`
- `localhost`, and hosts ending in `.localhost`, `.local`, `.internal`, `.localdomain` or `.invalid`
- non-ASCII names, which must be written in `xn--` Punycode

A list that breaks a rule produces a 400 `invalid_request_error`. The check runs on agent create and update, and on session create and update when the request supplies `tools`.